What share of last week's Claude traffic ran on Priority Tier? For a Claude Console organization, the answer comes from token data and not from cost data, because `/v1/organizations/cost_report` carries no Priority Tier costs. The legacy Usage and Cost API's other endpoint, `/v1/organizations/usage_report/messages`, lets a query be filtered or grouped by service tier. In those results, Priority Tier consumption is whatever has `service_tier` set to `priority`.